An app that runs on Sonnet can bill a customer's linked organization when it uses `claude-sonnet-4-6`, `claude-sonnet-5`, `claude-sonnet-5-5` or `claude-sonnet-5-6`. For Opus, the choices are `claude-opus-4-5-20251101`, `claude-opus-4-6`, `claude-opus-4-7`, `claude-opus-4-8`, `claude-opus-5`, `claude-opus-5-5` and `claude-opus-5-6`. These eleven identifiers are the Sonnet and Opus models supported by Linked billing, which is in beta on the Claude API.